An audiobook publisher's script-cleanup pipeline has a retry loop with exponential backoff. On the 24th of an unusually heavy month it has been looping for six hours, and each call to Claude Platform on AWS still returns HTTP 429.

One cause that backoff cannot fix is the monthly spend cap. The Start, Build, and Scale usage tiers each have one. Once an organization's usage for the calendar month reaches its tier's cap, API requests fail with HTTP 429, and retries keep failing until one of two things happens: the clock reaches 00:00 UTC on the first day of the next month, or the organization moves to a higher tier.

The publisher can't wait a week, so an Admin requests a higher tier through **Request higher limits** on the Claude Console's **Rate limits** page. That request is the way both to restore access sooner and to raise the cap.